A revenue operations specialist has just finished installing two of Anthropic's role packages in Claude Code and is now hunting for a switch to turn them on. He cannot find one and suspects that he missed a step.

He missed nothing. Plugins from the anthropics/knowledge-work-plugins repository activate automatically once installed. What follows depends on the component. Skills, which hold domain expertise and step-by-step workflows, fire when relevant, so he does not call them by name. Slash commands, which are explicit actions that the user triggers, are available in his session.

With the sales and data plugins installed, for example, he can type either of these:

```
/sales:call-prep
/data:write-query
```

In both, the plugin's name comes before the colon and the command's name comes after it.